**What is the audit-notes.md file under examples/run1-toml in the code-migration-kit-with-claude-code repo? Can I run it?**

It isn't something you run. In Anthropic's GitHub repository anthropics/code-migration-kit-with-claude-code, `examples/run1-toml/audit-notes.md` is a preserved run artifact, and the folder's README describes its contents as run artifacts, "not runnable demos." The artifacts come from the kit's first dogfood run, which migrated the Python library toml 0.10.2 to TypeScript. That library is on PyPI under the MIT license, by uiri and contributors, and it was analyzed but never vendored. The file itself is titled "Inventory audit notes (skeptic round 1)" and records what that audit round found when it checked the migration's inventory rows against the code they cite.